A long multi-turn chat built on Claude Mythos 5.2 in Microsoft Foundry may grow toward the context window limit and need older turns summarized automatically. The Azure-hosted variant does not list that model for the job, nor Claude Mythos 5.1 or 5, nor Claude Fable 5.2, 5.1 or 5. The Foundry variant that lists all six for threshold compaction, as a Messages API beta, is Microsoft Foundry (hosted on Anthropic).